The quality-control step of the PeakVI reference, a file in the scvi-tools skill of Anthropic's Bio-Research plugin, applies three filters to scATAC-seq data. A cell must have more than 500 peaks to be kept. A cell with 50,000 or more peaks is removed as a potential doublet. A peak must be accessible in at least 10 cells. The `n_peaks` column holds the number of peaks per cell.

```python
adata = adata[adata.obs['n_peaks'] > 500].copy()
adata = adata[adata.obs['n_peaks'] < 50000].copy()  # Remove potential doublets

sc.pp.filter_genes(adata, min_cells=10)
```